A support analyst notices something odd in her team's chat logs. Turn three of a conversation is labeled as having switched from Claude Fable 5 to Claude Opus 4.8. Turn four shows `claude-opus-4-8` as its model, yet it carries no label at all. The logging code looks only for `{"type": "fallback"}` content blocks.

Turn four is a sticky-served turn. With server-side fallback on the Messages API (beta `server-side-fallback-2026-06-01`, available on the Claude API and Claude Platform on AWS), this is a turn sent directly to the fallback model because an earlier turn in the same conversation fell back. No switch takes place inside its content, so there is no boundary for a block to mark, and a block-only check misses it.

The logger should also read `response.usage.iterations`. An entry whose `type` is `"fallback_message"` shows that a fallback model served the turn, whether or not it was sticky.